**Definitions load upfront on an Azure-hosted deployment even with `ENABLE_TOOL_SEARCH` set**

A Claude Agent SDK agent may load all of its tool definitions upfront although `ENABLE_TOOL_SEARCH` asks for tool search, meaning on-demand discovery. One cause is a server-side rejection: the deployment refuses the feature, the SDK notices, and it falls back to upfront loading there. Changing the variable has no effect on a refusal that originates in the deployment. This is how Microsoft Foundry deployments hosted on Azure behave, as tool search is unsupported on them.